**Q: I'm thinking of building on Anthropic's Claude for Financial Advisors plugin. If I send a pull request to the GitHub repo, how likely is it that someone looks at it?**

It may never get a response. The CONTRIBUTING.md of anthropics/claude-for-financial-advisors states in bold that the repository "is not actively maintained or monitored." Anthropic published it as a reference implementation, so both pull requests and issues may go unanswered, and the README adds that the project is not accepting contributions. The contributing guide still has a use: it is written for anyone forking or adapting the plugin, and its guidance also applies to any pull request that does get reviewed.